A contract designer inherits an old gearbox cover model and wants thirty versions with different rib counts, unsure how the previous owner built it. The design-space-explore skill in Anthropic's Claude for Manufacturing plugin names this as its most likely real-world blocker: a base model that isn't properly parametric. A parametric model is built from driving dimensions, so changing one regenerates the geometry. Claude is told to detect a non-parametric base and report it before generating anything in Autodesk Fusion. A second check concerns ties to other designs. When the model has external references or in-context relationships, variant generation can break them, so the skill detects these and warns before generating. The designer learns about either problem up front, before a batch has run.